A split selected by score and a noise floor larger than the effect sought are two high-severity findings in an audit of an eval used to compare Claude models, prompts or configurations. The first means that cases were assigned to train and test by baseline score, not drawn at random. The second concerns the noise floor, the half-width of the paired-difference 95% confidence interval on the target metric, when it exceeds the change being looked for. Each is likely to make the numbers actively misleading, so the audit report leads with them.